# Test plan for a workspace provisioning client

This plan covers a client that creates workspaces and attaches customer-owned buckets through the Admin API for Enterprise Frontier Safeguards (beta). An attach request can carry `safeguards_storage` and `transcripts_storage`. Each case stubs a response and asserts what the client does next.

**Case 1: bucket refused in `transcripts_storage`.** The stub returns a 400 error. Nothing was attached, including `safeguards_storage`. Whichever of these errors it is, the client may offer to send the same request with `transcripts_storage` removed. When the stub accepts that second request, assert that the client reports only `safeguards_storage` as attached.

**Case 2: the fallback is refused too.** The request without `transcripts_storage` returns `transcripts_storage_required`. Assert that the client stops and shows both remedies: pick a bucket that can receive Transcripts and Safety Cases, or contact the Anthropic account team.

**Case 3: partial save with a precondition.** The response says some changes might have been saved, and its message asks for `safeguards_storage` to be set to `none` first. Assert two calls in order: that change, then the identical original request. In a Java or PHP client the field is `safeguardsStorage`; in C# or Go it's `SafeguardsStorage`.

**Case 4: incomplete create.** A create returns `workspace_created_incomplete` with a message to update the workspace. Assert that the create isn't resent and that the update targets the ID in `error.details.workspace_id`.

**Case 5: the same response under Legacy Zero Data Retention (ZDR).** With an organization that has Legacy ZDR, assert that the client sends no update, archives that workspace and then creates a new one.